Leila is on call for an agent that compiles market reports, and every failed background job pages her with the same vague alert. She wants the alert to say what kind of failure happened.

Workflow runs in Claude Managed Agents (beta), the background work that a session's agent starts, report errors with a `type` and a `message`. The types include:

- `timeout_error`: the run reached its time limit.
- `program_error`: the plan, a program the agent wrote, failed, or the server refused it.
- `thread_limit_error`: the run exceeded the limit on how many threads a run can create.
- `unknown_error`: a failure that has no type of its own.

For a `timeout_error`, the `message` is a short explanation written by the server that never contains content from the run or its agents. Leila finds the error in `error` on `workflow_run.error` events and in `result.error` on `workflow_run.status_ended`.